**"Could not load credentials" in Claude Code on Vertex**

"Could not load credentials", when Claude Code reports it on Vertex, is fixed the way it would be for any GCP CLI tool, since Claude Code uses the standard provider SDK. Confirm that this command has been run:

```bash
gcloud auth application-default login
```

Then confirm that two environment variables are set: `ANTHROPIC_VERTEX_PROJECT_ID` and `CLOUD_ML_REGION`.